The DocSend connector for Claude includes seven tools for creating and updating Dropbox DocSend Spaces and their parts. Four of them create things: `create_space`, `create_space_folder`, `create_space_group` and `create_space_link`. Three of them update things: `update_space`, `update_space_group` and `update_space_link`. All seven appear in the tool list of the connector's Claude marketplace listing.